Before trusting a set of guides, Tomasz, who maintains a meeting bot for a small agency, wants to know which release of the library they were written against, so he can compare it with the copy on his build machine.

The guides he has are in the `zoom-meeting-sdk-windows` skill of the Zoom plugin, a partner-built Claude plugin in the GitHub repository anthropics/knowledge-work-plugins. The skill states its baseline in a "Documentation Version" line: the documentation is based on Zoom Windows Meeting SDK v6.7.2.26830. That SDK is Zoom's native C++ kit for embedding meetings in Windows desktop applications.

Tomasz can check his installed version against v6.7.2.26830. The skill also lists Zoom's own resources: official docs at https://developers.zoom.us/docs/meeting-sdk/windows/, the API reference at https://marketplacefront.zoom.us/sdk/meeting/windows/annotated.html, and the SDK download at https://marketplace.zoom.us/.